Rtl Chat Fixer is a plugin listed in the Claude marketplace. It fixes jumbled right-to-left (RTL) text in Cowork and Claude Desktop chat. The plugin's method is to teach Claude how to structure mixed-direction responses, meaning replies in which text running in different directions appears together. Its listing names Hebrew, Arabic, Persian and Urdu as covered languages and extends the coverage to other RTL languages as well.